The audience claim of an access token is one way a Model Context Protocol (MCP) server determines whether the token is meant for it. In MCP authorization, version 2026-07-28, servers MUST only accept tokens specifically intended for themselves. They MUST reject tokens that do not include them in the audience claim, or otherwise verify that they are the intended recipient of the token.